Developers on Lena's team pick `opus` when they start sessions, and she wants that short name to land on one specific model version that her Google Cloud project serves. She administers a Claude Code self-hosted environment, the public beta on Team and Enterprise plans where her own runners execute cloud sessions.

The tool for this is the set of per-family pinning variables, described for each provider under "Pin model versions". For both Amazon Bedrock and Google Cloud's Agent Platform, these variables do reach sessions when she sets them in the runner's environment. That separates them from `ANTHROPIC_MODEL` and `ANTHROPIC_DEFAULT_MODEL`, which the runner strips out.

Their reach has a limit. They decide what an alias such as `opus` resolves to. They have no say over a full model ID, so a session that arrives with a full ID isn't redirected by Lena's pin.